Canceling a subscription to Claude Models on Google Cloud (Anthropic managed) does not detach any workspace from customer-owned storage, and deleting the project doesn't either. Customer-owned storage is the Enterprise Frontier Safeguards (EFS, in beta) feature that keeps a workspace's Sealed Safety Data in a bucket in your own cloud account. Complete the steps to stop using that bucket before you cancel or delete anything, and follow them in order. They begin with taking every workspace off the bucket and end with removing Anthropic's grants. Running them out of order can lose data.